**Decision Guide: Which Part of the Whatagraph Marketing Plugin Fits the Question?**

The Claude marketplace listing for the Whatagraph Marketing plugin names seven items among what it includes: `account-changes`, `add-missing-data`, `budget-pacing`, `client-setup`, `creative-review`, `daily-check` and `portfolio-check`. Four common questions map onto four of them, going by the listing's descriptions.

**"I manage several clients. Where should I look first?"** Choose `portfolio-check`. It sweeps every client and ad account in Whatagraph in one pass and returns one table, with the accounts needing attention at the top. The sweep is read-only.

**"What started, stopped or shifted?"** Choose `account-changes`. It lists the campaigns, ad sets, ad groups and ads that began running, stopped running or moved spend sharply. Results are given by client, and the amount of spend at stake determines the ranking.

**"Will we finish on budget?"** Choose `budget-pacing`. It compares spend to date with the plan, projects spend to the end of the month or the end of the flight (a campaign's scheduled run), and gives the daily spend required to land on budget. Its scope spans clients, channels and campaigns.

**"Which ads are working, and what do they have in common?"** Choose `creative-review`. It examines the actual ad images beside their results on Meta, Google, TikTok, LinkedIn and other channels. The review picks out winners and losers, notes what the best creatives share, and covers fatigue.